**Review of a work plan for Claude for M365 in Excel**

A colleague proposed this plan for a month-end cleanup:

> Open all six regional workbooks in Excel. In each workbook's Claude pane, send "Clean up this whole workbook and rebuild the summaries." Let them all run together.

**Comment 1: the panes share one process.** The six workbooks would sit in one Excel instance and therefore in one Excel process. Each has a separate Claude pane, but all the panes send commands to that process. Office keeps at most 50 command batches waiting, and additional batches produce errors. On a computer short of CPU or memory, waits lengthen and Excel can stall or crash.

**Comment 2: too much is open.** Close the workbooks that are not being worked on. These files are large, so handle one at a time. Should Excel run out of memory with several workbooks open, open Excel in a new instance.

**Comment 3: the request has no scope.** "This whole workbook" gives Claude more than the task needs. A single Claude read in Excel returns 2,000 cells with data at most, so a large sheet takes several steps to read. Name the sheet and range, or copy the needed sheets into a new workbook.

**Comment 4: two jobs are bundled together.** Split the cleanup and the summaries into smaller requests, and send them one step at a time.

Revised plan:

> Open the North workbook only. Ask: "On the Sales sheet, clean up A1:H1500." When that finishes, ask for the summary. Close the file, then open the next region.